Regular stakeholder reviews are the first item in the pilot review cadence, a schedule for reviewing an AI pilot, that Anthropic's Enterprise AI Transformation Guide suggests. Their job is to translate raw metrics into actionable insights. The guide pairs them with weekly dashboards, which should do three things: highlight adoption trends, identify user segments that are struggling, and flag any quality issues. Its example of an adoption trend is showing that customer service adoption grew week-over-week.